**Configure Third-Party Inference… in Claude Desktop**

**Developer → Configure Third-Party Inference…** is the menu item that opens Claude Desktop's in-app configuration window, where third-party inference is set up. It lives in the **Developer** menu, which first has to be turned on through **Help → Troubleshooting → Enable Developer Mode**. On macOS, both paths start in the menu bar. On Windows and Linux, they start in the application menu ☰ in the top-left of the sign-in screen.